**Starting a session with one end user's credential**

Running a Claude Managed Agents session on behalf of a particular end user takes two Python SDK calls once the agent exists and that user's MCP (Model Context Protocol) credential is stored in a vault, the per-user credential container. First comes a cloud environment, here with unrestricted networking, from `client.beta.environments.create`. Then `client.beta.sessions.create` joins that environment, a specific agent version and the user's vault. The agent definition only lists the MCP server; the credential is wired in at session creation through `vault_ids`.

```python
# client = Anthropic(); agent and vault were created earlier
env = client.beta.environments.create(
    name="github-env",
    config={"type": "cloud", "networking": {"type": "unrestricted"}},
)
session = client.beta.sessions.create(
    environment_id=env.id,
    agent={"type": "agent", "id": agent.id, "version": agent.version},
    vault_ids=[vault.id],
    title="Repo review",
)
```